**Q: I run several Claude Code sessions that message each other. After I moved one conversation to the background, the others listed it twice, and messages kept landing in the old terminal. Did I set something up wrong?**

No, that was how Claude Code behaved before v2.1.260. The terminal you moved the conversation from could stay listed as a second interactive session under the conversation's name. A session that had messaged the conversation before the move also kept delivering to that terminal.

Version 2.1.260 fixed both problems. After you backgrounded a session, your other sessions' agent listing showed the conversation once, as its background session, and their messages to it no longer reached the original terminal. Background sessions are managed in agent view (`claude agents`), which is in research preview.